Counting failures per tool seemed to require two passes over each conversation, so a developer at a concert ticketing company built an index of Claude's calls first and joined the outputs to it afterward. Her code runs in an AI security server, the service that Inference hooks (Claude Enterprise organizations only) ask for an allow or deny verdict.

The join is unnecessary. Each `tool_result` block repeats the tool's name in `tool_name`, so a policy can condition on which tool produced an output without cross-referencing the earlier `tool_use` block. The block's `content` is the output as text, with parts joined by newlines, and `is_error` says whether the call failed.

```python
if block["type"] == "tool_result" and block["is_error"]:
    tool = block.get("tool_name") or "unknown"
    failures[tool] = failures.get(tool, 0) + 1
```

`tool_name` can be `null` when the name isn't known, which the `"unknown"` fallback handles.